When a user says "my CLAUDE.md is too long" or asks to "refactor CLAUDE.md", those words match phrases listed in one skill's description as occasions for using it. "audit my CLAUDE.md" and "compose a CLAUDE.md" appear in the same list. The skill meant for these requests is `claude-md-composer`, which is included in the Claude marketplace plugin Claude Md Composer.